**Pull request: enable `strict: true` on the calendar agent's booking tools**

*What changes.* The agent runs on Claude Sonnet 5.5 through the Claude API and sends 23 tools per request. This PR turns on strict tool use, the structured outputs mode that holds tool inputs to their schema, for the four booking tools only.

*Why not all 23.* Claude 5.5 and earlier models allow 20 tools with `strict: true` in a request. The 19 tools left non-strict don't count toward that number, so we use 4 of 20.

*The limit we nearly hit.* A request on these models may also hold at most 24 optional parameters and 16 union-type parameters (`anyOf` or type arrays), and additional internal limits apply too. All of these totals are combined across every strict schema in the request. A parameter is optional when `required` doesn't list it. Each booking tool had six, and four times six is exactly 24. JSON output schemas share that count, so adding one with an optional field would have gone over.

*Mitigation.* `duration_minutes` and `reminder` always have a reasonable default, so both are now required in all four tools, and Claude supplies the default explicitly. The optional count drops to 16. Making parameters required is also the remedy if the API returns `Schema is too complex for compilation.`

*Data handling note.* Strict tool use shares the grammar pipeline with JSON outputs, so it has the same qualified zero data retention (ZDR) eligibility. Prompts and outputs aren't stored, only the JSON schema is cached (up to 24 hours since last use), and restrictions apply to Covered Models.